`anthropic.Anthropic()` in the Anthropic Python SDK can be constructed with no credential arguments for an Idira Secure Workload Access (SWA) workload using Workload Identity Federation. It reads the JWT-SVID (identity token) that spiffe-helper writes to the file named by `ANTHROPIC_IDENTITY_TOKEN_FILE`, along with `ANTHROPIC_FEDERATION_RULE_ID`, `ANTHROPIC_ORGANIZATION_ID`, `ANTHROPIC_SERVICE_ACCOUNT_ID`, and `ANTHROPIC_WORKSPACE_ID`. Those variables must be set where the code runs.

```python
import anthropic

client = anthropic.Anthropic()

message = client.messages.create(
    model="claude-opus-5-6",
    max_tokens=1024,
    messages=[{"role": "user", "content": "Hello, Claude"}],
)
print(next(block.text for block in message.content if block.type == "text"))
```